**Searching a thinking event for the reasoning**

Curious why her garden-planning agent chose certain plants, Ingrid saves every `agent.thinking` event to a file. She finds no sentences in them and suspects that her parser is dropping a field.

Her parser is fine. The agent runs on Managed Agents on Amazon Bedrock, and on the session stream of the beta Claude API (`GET /anthropic/v1/sessions/{session_id}/events/stream`) this event is a progress signal, not a content carrier. It indicates that the agent is making forward progress through extended thinking. Its three fields are:

- `type`, which is always `"agent.thinking"`
- `id`, a unique identifier for the event
- `processed_at`, a date-time timestamp of when the thinking was produced

Ingrid can use these events to show that the agent is still advancing, for example with a last-active time. The agent's response to her comes separately, in an `agent.message` event.